**Tinysend plugin for Claude: what do I actually get when I add it?**

Three pieces come with it, according to its Claude marketplace listing. The first is a connector named Tinysend, which connects to mcp.tinysend.com. The other two are skills, each described with what it covers and when it should be used. The `tinysend-newsletters` skill handles ongoing newsletter work such as drafts, sending and subscriber changes. The `tinysend-onboarding` skill handles getting started, including finding the newsletters the connection may use. Together they make up the plugin from system operator for writing, sending and following tinysend newsletters.